**The workflow runtime in Claude Code**

The workflow runtime is the part of Claude Code that executes a dynamic workflow, a JavaScript script Claude writes to orchestrate many subagents. It runs the script in an isolated environment, kept apart from your conversation. Intermediate results are held in the script's variables and do not enter Claude's context. As the run moves forward, the runtime records what each agent returned, and this record is what lets you resume the run within the same session. Dynamic workflows are available on all paid plans; on Pro, turn them on from the Dynamic workflows row in `/config`.